# The environment key and the dispatcher's certificate, side by side

A Kubernetes deployment of self-hosted Claude Managed Agents includes a dispatcher, which polls the server for work and assigns each session its own sandbox pod. Two renewals end with a dispatcher restart: the one for the environment key that the Helm charts created, and the one for the dispatcher's certificate. They differ in every earlier step.

| | Charts' environment key | Dispatcher's certificate |
| --- | --- | --- |
| Valid for | 365 days | 825 days |
| When to renew | At least once in the last 60 days | Before it expires |
| First step | `helm upgrade` of the server chart | The install's `openssl` command and the two `kubectl` commands after it |
| Last step | Restart the dispatcher | Restart the dispatcher |

**The key.** Look up its expiry with `kubectl -n cma describe secret cma-environment`. The server also warns you late in the key's life: in the last 30 days, each request using the key logs a message that begins `environment key is within 30 days of expiry`. To renew, work from the top directory of the installed release's archive:

```bash
helm upgrade cma-server kubernetes/server/chart --namespace cma-server -f cma-server-values.yaml --wait
kubectl -n cma rollout restart deployment/cma-dispatcher
```

The restart is what makes the dispatcher read the new key.

**The certificate.** Renewal reuses the install step titled "Create the sandboxes' namespace and certificate." Repeat the `openssl` command from that step, then the two `kubectl` commands that come after it. Afterward, run `kubectl -n cma rollout restart deployment/cma-dispatcher`, the same restart as for the key.